**Change request: adapting an MCP tunnel's Helm values for a network with a forward proxy**

*Scope.* A Claude Enterprise MCP tunnel install on Kubernetes whose connections to Anthropic pass through `proxy.example.corp:3128`. Networks without a forward proxy need none of these changes.

*Change 1: the address.* The setup component and the tunnel client both receive `HTTPS_PROXY`. Merge it into keys that already exist, such as `tunnel`.

```yaml
setup:
  extraEnv:
    - {name: HTTPS_PROXY, value: "http://proxy.example.corp:3128"}
tunnel:
  client:
    extraEnv:
      - {name: HTTPS_PROXY, value: "http://proxy.example.corp:3128"}
```

The value begins with `http://`. `HTTP_PROXY` stays unset. `NO_PROXY` isn't required, as the forward proxy carries connections to Anthropic and nothing else.

*Change 2: a request to the network team.* If the forward proxy requires credentials, ask for a rule that passes the tunnel stack without them. Embedding them in the address is rejected because the pod spec and the Helm history would both store them.

*Change 3, conditional: egress.* Add this block only when the chart's egress policy is used.

```yaml
networkPolicy:
  egress:
    enabled: true
    anthropic: {port: 3128, cidrs: [10.20.0.15/32]}
    mcpServers:
      - {labels: {app: docs-mcp}, namespace: docs, port: 8080}
      - {cidr: 10.0.12.7/32, port: 9000}
```

`anthropic` takes the forward proxy's IP ranges and port. Once `mcpServers` has an entry, the default allowance for pods in the release's namespace is gone, so list MCP servers from that namespace too.

*Change 4, conditional: images.* For images built for the forward proxy, set `repository` and `digest` under `gateway.image` (`tunnel-gateway`) and `tunnel.client.image` (`tunnel-client`), reusing the `gateway` and `tunnel` keys. Create the pull Secret named in `imagePullSecrets` before deploying.

*Acceptance.* Where images were built, the rendered chart shows their digests.